A brand-new plugin whose skills failed to finish registering with claude.ai should not be created a second time through the Claude Plugins API, since the name now exists and the result would be `409 plugin_name_taken`. Add the same files to it as a version, then work with the version that the successful upload returns. Proceed even while the first scan is `processing` or the header says `x-should-retry: false`. The plugin's ID is in `details.plugin_id` of the `registration_pending` error from Create a plugin.